Fix requests in a mobile release workflow can be handled by an AI agent through tools whose names describe their actions: `approve_fix_request` for approval, `create_fix_request` for a new request, `get_fix_request` for retrieval, and `get_fix_request_form_fields_settings` for the settings of the form fields. These four fix request tools belong to the Runway (runway.team) connector for Claude.